If you have to commit and push by hand before Claude Code works on a GitLab, Bitbucket, or Azure DevOps pull request, one possible cause is your configuration. A managed hook on shell commands, or an ask rule covering `git push`, hands those two steps back to you on these hosts when you're in a terminal. The same settings don't have that effect on GitHub, where the `/ship` command goes ahead with its commit and push.